How long can the main instructions of an Agent Skill run before they should be divided? For optimal performance, the recommendation is fewer than 500 lines. An author who sees the count nearing that figure moves material out into separate files and leaves pointers to them, so that Claude reads the extra detail only if a task calls for it. The count refers to the body of `SKILL.md`, the Markdown that follows the YAML frontmatter.